**The roi-attribution skill in the Common Room plugin**

The Common Room plugin, kept in the partner-built folder of the anthropics/knowledge-work-plugins repository on GitHub, connects Claude to Common Room's MCP server. One of its skills, roi-attribution, links what sales reps do in Common Room to what later appears in Salesforce: opportunities, pipeline and closed-won deals. Its order of work is fixed. It first settles the customer's definitions of stages, opportunity types, amount, match rule and timing. It then counts outcomes, credits them to rep actions where the data permits, and can save the attributed accounts as a segment.

Definitions come first because, according to the skill, each customer means something different by "pipeline", "won" and "touched by Common Room". The skill's own phrase is that "the definitions are the deliverable". Claude is told to agree them before any computation and to restate them alongside every figure.

The skill is intended for questions about ROI and attribution, for "did Common Room source or influence this pipeline", for the effect of a play or a rep on deals, and for QBR/EBR value reports. A question about activity alone is handled by a sibling skill, manager-report.

Four tools supply the data:

- `commonroom_get_catalog` returns the catalog in which the CRM object types are found.
- `commonroom_list_objects` reads CRM records.
- `commonroom_query_analytics` reports rep actions.
- `commonroom_list_action_logs` gives per-contact workflow history, and it works only where contact actions are enabled.